Nearly half of the engineers at Ramp, a financial operations platform, worked with one AI coding tool every week, and many did so each day. Anthropic's customer story gave these usage levels as a sign of high retention, rounding the weekly share to 50% weekly active usage across engineering in its summary of results. The tool in question was Claude Code.